The cluster behind a quiz-generation tool shows more disks than the team has live agent sessions. Which ones belong to sessions that were already deleted?

In self-hosted Claude Managed Agents on Kubernetes, the dispatcher's log can answer. The dispatcher manages sandbox pods and their `/workspace` volumes, and this command can print a line for each session that appears deleted and still has a volume:

```bash
kubectl -n cma logs deployment/cma-dispatcher --since=6m \
  | grep "could not check the claim's session" | grep "403 Forbidden"
```

The ID follows `session_id`. These lines are written every 5 minutes, so if a session is missing, wait 5 minutes and rerun. If it's still missing, query it directly:

```bash
kubectl -n cma get sandboxes -l anthropic.com/session-id=<session-id>
```

An empty result means the volume is gone. Outside Google Kubernetes Engine, use `sandboxclaims` in place of `sandboxes`. Confirm that a session is deleted before freeing anything.